The 1M context window is a window of about one million tokens that some models offer in Claude Desktop on Claude for Government. A context window is the amount of conversation Claude keeps in view at once, and a token is roughly a word or part of one. New conversations and tasks on such a model use the 1M window. On Claude Desktop versions before 2.31226.0, check that the 1M entry is selected when you start new work.